Reviewing a schema before it ships in a HIPAA-ready Claude API application takes four questions. Does any property name identify a patient? Does an `enum` list one? Does a `const` fix a patient-specific value? Does a `pattern` regular expression embed one? A yes to any of them means that the detail has to move into message content, where it is protected under HIPAA safeguards. The check follows from the ban on protected health information (PHI) in schemas for structured outputs and `strict: true` tools.